**Q: Just got the 10x Genomics extension running in the Claude Desktop App. What do people typically ask it to do?**

Five use cases are common:

- Setting up a Cell Ranger count analysis.
- Setting up a Cell Ranger multi analysis with multiplexing.
- Batch processing multiple samples.
- Monitoring analyses and downloading their results.
- Interpreting QC (quality control) metrics and results.

You request each of these in natural language, and the extension translates conversational requests into actions on the 10x Cloud Analysis platform. The list reaches past launching pipelines, so once an analysis is done you can also ask Claude to help you interpret its QC metrics.